**Do I need a separate request to learn what a paused session spent?**

*When my Claude Managed Agents session stops on its budget, I currently fetch the session again to display the cost. It feels redundant. Is the number already somewhere on the stream?*

It is, and its position is predictable. At a budget pause, a `session.usage` event always comes directly before the `session.status_idle` event that has `stop_reason: budget_reached`. That usage event is a snapshot of the session's cumulative usage and its tracked list cost, given in `list_cost` as `{amount, currency}` rounded to the nearest cent.

Keep the most recent `session.usage` as you read, and when the budget idle arrives you already hold the cost of the work that hit the cap. Read it from the session stream, since child threads' own streams do not carry this event.